**Which errors should my handler expect from the compliance settings update call, and where is the code in the body?**

Look in `error.details.error_code` of the response body. The Claude API's Update Compliance Settings endpoint, `POST /v1/organizations/compliance_settings`, has two codes of its own:

- `compliance_api_in_use` comes with HTTP status 400. The Compliance API can't be disabled because the organization has a feature that requires it, and the message names the feature.
- `sandbox_egress_restricted` comes with HTTP status 403.

Those two are not the full set of failures. Like any method, this endpoint can also return the general HTTP errors of the Claude API, so keep a fallback branch for those.